**Decision guide: can your organization run Claude Tag, and can you set it up?**

Claude Tag puts Claude to work in a team's Slack channels. Four questions settle whether setup is possible.

**Which plan is the organization on?** A Team or Enterprise plan on Anthropic's first-party service qualifies. Free, Pro, Max, and Ultra are individual plans and don't. Third-party deployments don't qualify either. A Team or Enterprise plan can be started at claude.com/pricing.

**Does the organization have an excluding configuration?** Any one of these three makes Claude Tag unavailable:

- Zero Data Retention (ZDR), which doesn't permit the channel memory and session transcripts that Claude Tag stores
- Customer-managed encryption (CMEK)
- The HIPAA configuration for Claude Code (local mode) and Cowork (local mode)

**Are you an Owner of this specific Claude organization?** Setup pairs a Slack workspace with the organization and turns Claude Tag on, and both actions are reserved for the Owner role. Roles belong to one organization at a time, so someone who is an Owner of a different organization gains nothing from that role here. A non-Owner has two options: ask an Owner to run setup, or have an Owner promote them at `claude.ai/admin-settings/members`.

**Is there a usage balance to draw from?** Claude's work in channels is paid for out of the organization's usage balance. For Team plans this is a hard condition, because nothing runs until usage credits are loaded. Credits are sold at `claude.ai/admin-settings/usage`.

An Owner on an eligible plan, in an organization with none of the three configurations, can begin setup at `claude.ai/admin-settings/claude-tag`.